Every afternoon, Omar attaches a dozen sensor logs to a chat one by one, lets Claude clean them on his Windows PC, and copies the results back by hand. He would prefer that the code work in his project directory.

Claude Science runs code on a Mac or Windows PC in a virtual machine that is separate from files he hasn't added. To open a folder to it, he selects **+** in the message box and then **Add folder**. Code can then read, save, and overwrite files in that folder. Saving needs Claude desktop app version 19.9903.1 or later.

Deleting is a separate permission. Once Omar allows deleting in the folder, code can also delete files there permanently. Overwriting is possible as soon as the folder is added, so his original logs can be replaced.